`null` as an allowed value, paired with listing every property as required, is good practice on any model for avoiding lost values in Claude structured outputs. Here `subtitle` is required but may be `null` when the input has none:

```json
{
  "type": "object",
  "properties": {
    "title": { "type": "string" },
    "subtitle": { "type": ["string", "null"] }
  },
  "required": ["title", "subtitle"],
  "additionalProperties": false
}
```

On Claude 5.5 and earlier models, each property that allows `null` counts toward the limit on union types.